**Q: Is Claude's computer use a completely separate system I have to learn? I've already built apps where Claude calls my own functions.**

You already know the mechanics. Computer use in Claude works exactly like regular tool use and is built on the same foundation. In ordinary tool use, Claude asks your server to run something like a weather API call or a database function. In computer use, Claude makes requests to control a computer interface, such as a mouse click or keyboard input. The exchange keeps the same pattern: you describe the tool, Claude sends a tool use request, your server carries it out, and you return the result. What changes is the work the tool performs.